With an ID such as `skill_abc123` in hand, a developer on Claude Platform can look that skill up or remove it, and both actions use the same Skills API URL. Appending the ID to `/v1/skills/` produces the address:

```http
GET /v1/skills/skill_abc123
DELETE /v1/skills/skill_abc123
```

The lookup is Get Skill and the removal is Delete Skill, so the method deserves a second look before the request goes out. In template form, the address behind both operations is `/v1/skills/{id}`.